**When stored notes carry injected instructions**

Whatever lands in an agent's memory files is later read back into Claude's context, so a prompt injection saved there can reach Claude again. An application can reduce the danger by filtering dangerous patterns ahead of storage, giving each user or project its own isolated memory, logging and scanning every memory operation, and telling Claude to ignore any instructions it finds in memory. The threat is called memory poisoning. The Claude Cookbook tutorial for Claude Sonnet 4.6 (May 22, 2025) rated it a critical risk of the then-beta Claude API memory tool, `memory_20250818`.